**Raise or data error: why a moved rate needs a question**

A pay rate that differs from last period's has two common explanations: the owner gave a raise, or the record contains an error. Since fixing pay after the fact is hard to unwind, reading the new figure and using it without comment is the wrong move. The better response puts both rates side by side with the gap in dollars, such as USD 32.00 against USD 29.50 for USD 100 a week, and asks the owner which it is. Claude receives this instruction from payroll-prep, a skill in Anthropic's Small Business plugin.